**Q: My Claude Managed Agents research agent already delegates to copies of itself. I assumed that makes workflows redundant, so should I switch them off?**

Leave them on. In the basic Managed Agents (beta) setup where the roster of delegates is only `{"type": "self"}`, the `multiagent` block keeps `"workflows": {"type": "enabled"}`. Dynamic workflows let the agent start a workflow run, which handles work with many pieces better than a roster does. The `system` prompt should say when to start one, for example:

"When a request needs dozens of sources read, start a workflow run that reads them in parallel and combines the findings."

One exception applies. An agent that answers one question at a time and delegates that question's reading to copies of itself uses `workflows: {"type": "disabled"}` and drops that sentence, unless the question spans hundreds of documents.